**Q: Ultra includes $200 a month in API credits. That gets my organization the Build tier, correct?**

Not quite. When a Claude Console organization is linked to an eligible Claude Max, Ultra, or Team plan, it moves up to at least the Start usage tier. The move to at least the Build tier requires monthly credits *over* $200 USD, and Ultra's credit is exactly $200 USD. Linking Ultra therefore guarantees Start, as does linking Max with its $100 USD.

A Team plan can pass the threshold because credits for all seats are pooled: three Premium seats at $100 USD each give $300 USD a month, which means at least Build. Both tiers are minimums for the linked organization.